To launch her language server with the right flags and environment, Nkechi wrapped it in a shell script. She also finds that its lint messages crowd Claude's context after every edit.

The `lspServers` config in a Claude Code plugin manifest, `.claude-plugin/plugin.json`, has optional fields for these needs:

- `args`: arguments passed to the server
- `env`: environment variables for the server process
- `initializationOptions`: options sent in the initialize request
- `settings`: settings sent by `workspace/didChangeConfiguration`
- `workspaceFolder`: the workspace folder path for the server
- `diagnostics`: whether diagnostics are pushed into context after edits, `true` by default

```json
{
  "lspServers": {
    "go": {
      "command": "gopls",
      "args": ["serve"],
      "extensionToLanguage": { ".go": "go" },
      "diagnostics": false
    }
  }
}
```

Setting `diagnostics` to `false` silences those messages. `command` and `extensionToLanguage` remain required, and a misspelled key fails validation as unknown.